**The Locked down profile and remaining non-Anthropic hosts**

The Locked down profile is a complete configuration for turning off the connections that Claude Desktop on third-party (3P) makes to Anthropic. It also names the hosts that the app reaches for Code sessions, which belong to the connections to other hosts that remain afterward. A second remaining connection comes from the virtual machine of tasks, which checks for its own updates directly. On Windows devices, Windows Error Reporting and certificate checks are further items to review.